When a document is due for its next turn, Claude can prepare the draft for a lawyer to review. The inputs it gathers are pleadings, earlier versions, and Outlook context, and each change it makes is tracked for the audit trail. Anthropic describes this workflow for legal teams as part of Claude for Microsoft 365, which places Claude inside Word.